A two-person agency sells a tool that drafts real-estate listings with Claude, and all of its traffic goes through Vertex AI. The founders want to know where the money goes before they cut anything.

The preferred measurement is the Usage and Cost Analytics API, but its documentation does not list Amazon Bedrock, Vertex AI or Microsoft Foundry traffic, so the agency should not assume coverage. Teams with no credential for those reports, including individual accounts, face the same gap. The fallback is to estimate the token profile from the code that builds each request: system prompt and tool schema size, inlined reference material, loop depth, media, output length, model, `effort` and caching.

This reading remains necessary when the reports are available. They count tokens and dollars, while structural facts, such as a style manual pasted into every call, appear only in the code.